**Q: One of my sign-in rules in Claude for Government says "stale value" and another says "target deactivated." Are they still doing anything?**

Neither is active; Claude for Government skips both during evaluation. Each sign-in rule carries a status line with these diagnostics:

* **Last matched** shows when the rule most recently matched someone, and **Never matched** appears if it hasn't.
* **target deactivated** means the organization the rule sends people to has been deactivated.
* **stale value** means the rule's condition refers to something that no longer exists, for example a domain that was removed from your verified list.

Since a new person whom no rule matches is refused, confirm that another rule covers the people those two were meant to place.